**Q: I suspect our proxy is why Claude never answers the first message on our Claude Code self-hosted runner. How do I get evidence from the runner's log?**

In a self-hosted environment (public beta, Team and Enterprise plans), these steps apply to runners on Claude Code v2.1.287 or later at the default `--log-level info`. Older runners log the lines later, or not at all.

1. Wait for `--startup-timeout-min` to pass, 15 minutes by default. The runner then stops the session and logs a line that contains `no child output for` and ends `— releasing`.
2. Search the log for `SDKStartup: SSE`. These lines follow a `finished: interrupted` line, a few lines after the first one.

Most of the SSE lines have no timestamp, so a log collector may show them elsewhere. Their text tells you what to check on the proxy.